**Questions and answers about the tools in Sequence's connector for Claude**

*How many tools does the Sequence connector offer?*
The Claude marketplace listing for Sequence, a connector that lets Claude work with billing and revenue data, names 18 tools. It adds that more tools are coming soon.

*What kinds of tools are they?*
Every named tool but one starts with "get" or "list." These 17 address customers, invoices, billing schedules, products, prices, credit notes and revenue. The remaining tool is `whoami`.

*Which tools relate to finding a customer?*
Customer lookup draws on tools including `listCustomers`, `getCustomer` and `listCustomerAliases`. Through this feature Claude can find customers, find their aliases and pull account details that give context.

*Where does Claude look to see how a customer is billed?*
That falls under inspecting billing setup, a feature for exploring billing schedules, products and price lists. Schedules have `getBillingSchedule` and `listBillingSchedules`, products have `getProduct` and `listProducts`, and prices have `listPrices`.

*Can credit notes be reviewed?*
Yes. With the Sequence connector, Claude can check credit notes and adjustments next to their related invoices. The credit note tools are `listCreditNotes` and `getCreditNote`.

*Does every kind of record have both a "get" and a "list" tool?*
Among the 18 named tools, customers, billing schedules, products and credit notes each have both forms. Prices appear only in `listPrices`, and customer aliases appear only in `listCustomerAliases`.